A university lab technician on an Enterprise plan sets up shared workstations with Claude Desktop. She wants the built-in browsing area used only for previewing students' own web apps, with outside websites closed to both the students and Claude.

The managed setting `disableBrowserExternalNavigation` does that:

```json
{
  "disableBrowserExternalNavigation": true
}
```

The value must be the JSON boolean `true`, as the string `"true"` is ignored. With it set, external sites are blocked for users and for Claude in the Browser pane, while localhost previews in the Code tab still load. In Cowork and chat, it turns off the built-in browser.

There is one more effect to expect. HTML files that users open in Desktop's SSH and WSL sessions don't run scripts. For the file pane, that behavior requires Claude Desktop v7.37095.0 or later.